An AWS account's retention mode on Amazon Bedrock is set to `none` as part of offering zero data retention (ZDR) to end customers, so that Bedrock blocks any model that would store requests or responses. Make the change in each AWS region you use, only in accounts that have ZDR, and check your models beforehand. Leave the mode alone and contact your Anthropic account team if the account or project serves Claude Fable, which `none` can block. For an account or project set up for Enterprise Frontier Safeguards, ask that team before changing its mode.